**Q: How does the Claude for Manufacturing trade study memo explain the losers?**

Each non-winning option gets a stated cause, and the trade-study-report skill distinguishes three cases:

- **Disqualified:** the option violated a hard requirement, and the memo names the constraint.
- **Never won under any plausible weighting:** the memo says so, per the sensitivity analysis, which looks at how the result depends on the criteria weights.
- **Won under some weightings but not the stated one:** the memo names where the option does win, so that a reviewer who weights things differently can see it wasn't ignored.

The aim is that a reviewer scanning the memo can tell why each option isn't the pick without re-deriving it from the comparison table.